**Why a Claude Desktop on 3P device may send no telemetry without being told to stop**

An administrator may find that Claude Desktop on third-party (3P) sends Anthropic neither crash reports nor product analytics, although nobody disabled them. This is expected when the configuration comes from a bootstrap server. In that setup, `disableEssentialTelemetry` and `disableNonessentialTelemetry` both count as `true` until the server's response gives them a value. A category is reported only once the response explicitly carries `false` for its key, so leaving a key out of the response keeps that category silent.